Fetching an MCP tunnel's connection token from the shell through the Claude Admin API takes a POST with no body, marked by `Content-Length: 0`. The tunnel's ID goes in the URL as `$TUNNEL_ID`, and `$ANTHROPIC_API_KEY` is sent as a bearer credential.

```bash
curl https://api.anthropic.com/v1/organizations/tunnels/$TUNNEL_ID/reveal_token \
    -X POST \
    -H 'Content-Length: 0' \
    -H 'anthropic-version: 2026-10-21' \
    -H 'anthropic-beta: mcp-tunnels-2026-05-19' \
    -H "Authorization: Bearer $ANTHROPIC_API_KEY"
```

This curl command targets Reveal Tunnel Token, which is deprecated, superseded by `/v1/tunnels` on the Claude API, and due for removal after a migration window.